The chief financial officer of a software company has a verbal outline of an acquisition offer and needs to see which points must be pinned down before anyone can estimate its effect on earnings.

Anthropic's merger-model skill, part of the investment-banking plugin in the anthropics/financial-services repository, tells Claude to gather six groups of deal terms:

- the offer price per share, or the premium to the current price
- the consideration mix, as % cash versus % stock
- new debt raised to fund the cash portion
- expected synergies, both revenue and cost, with their phase-in timeline
- transaction fees and financing costs
- the expected close date

Consideration is what the target's shareholders are paid with, and phase-in is the schedule on which synergies arrive. These terms are collected in Step 1, alongside the acquirer and target inputs, ahead of the purchase price analysis and the sources and uses table.